**Briefing: which Blast Radius reports were tested live**

Blast Radius is a Claude Code mod that holds a risky shell command and previews its effects. Its README separates what was run in Claude Code from what was checked in other ways.

*Run in Claude Code.* Three commands were exercised live, all before the fixes from the mod's pre-release review. The mod held `rm -rf build` for over 30 seconds, with Cancel leaving the files in place and Proceed deleting them. It listed the changed files for `git reset --hard`, and it held `git clean -fdx`.

*Checked against the classifier only.* Force pushes and migrations were not run; they were only checked against the mod's command classifier.

- For a force push, written as `git push --force`, `-f`, `--force-with-lease` or `+ref`, the pane shows the remote branch's commits that the local HEAD lacks. Those are the commits the push would drop.
- For `manage.py migrate`, `db:migrate`, `alembic upgrade` and `prisma migrate`, the pane shows pending migrations, taken from each tool's own status command.
- For any other `migrate` command, the pane offers only a note saying it can't list the pending migrations for that tool.

*Covered by Node tests.* The review fixes are covered by tests of the classifier, the measuring step and the hold queue, run with Node against a stand-in for Claude Code. As of the README, they had not been re-run in a live session.